For a podcast-production assistant built on Claude Managed Agents, a producer asks for a weekly digest of everything the agent remembers about show style. The developer lists the saved files, gets paths and sizes but no text, and adds a second request per file to fetch each body.

The files are memories in a memory store, the persistent collection of text documents that sessions mount (public beta). `memories.list` defaults to `view="basic"`, which returns metadata only, so the missing text is expected. Passing `view="full"` includes `content` in each memory, and the per-file fetch becomes unnecessary.

Using the Python SDK:

```python
for m in client.beta.memory_stores.memories.list(store.id, path_prefix="/", view="full"):
    if m.type == "memory":
        print(m.path, m.content)
```

The default `"basic"` view still fits a screen that shows only file names and sizes. The `type` check skips directory-like `"memory_prefix"` entries.